`pythonpath = ["."]` and `addopts = "-p tests._alias_httpx"` are the two settings under `[tool.pytest.ini_options]` that register an early pytest plugin for projects on `anthropic` Python SDK 1.x. The plugin aliases `httpx` to `httpx2`, the fork the SDK now uses, before `respx`, `pytest-httpx` and the test modules load. Those mocking tools patch `httpx`, so without the alias they miss the SDK's requests.

```python
# tests/_alias_httpx.py
import httpx2

httpx2.alias_httpx()
```

```toml
# pyproject.toml
[tool.pytest.ini_options]
addopts = "-p tests._alias_httpx"
pythonpath = ["."]
```